### Custom tools in Claude Managed Agents: execution happens in your process

A custom tool in Claude Managed Agents is a function that the developer's own client executes. The session announces each call with an `agent.custom_tool_use` event. If the call is permitted, the Python client passes `event.name` and `event.input` to its function and posts the output back as a `user.custom_tool_result` event through the SDK's beta namespace. In the snippet, `call_tool` is code that you supply.

```python
output = call_tool(event.name, event.input)
client.beta.sessions.events.send(
    session.id,
    events=[{
        "type": "user.custom_tool_result",
        "custom_tool_use_id": event.id,
        "content": [{"type": "text", "text": output}],
    }],
)
```